# Briefing: starting state, status and statistics in the Zoom Video SDK for Windows

The Windows API reference in the partner-built Zoom plugin (Anthropic's knowledge-work-plugins repository) defines three kinds of structure that describe media in a Zoom Video SDK session: options set when joining, status values and statistics.

**Options when joining.** `ZoomVideoSDKSessionContext`, the structure used to join a session, holds a `videoOption` of type `ZoomVideoSDKVideoOption` and an `audioOption` of type `ZoomVideoSDKAudioOption`. The video option has a single boolean, `localVideoOn`, for starting with video on. The audio option has two: `connect` for connecting to audio and `mute` for starting muted.

**Status.** `ZoomVideoSDKVideoStatus` has two booleans: `isOn` is true when video is transmitting, and `hasSource` is true when a camera is available. `ZoomVideoSDKAudioStatus` has `isMuted`, `isAudioConnected` and an `audioType` of type `ZoomVideoSDKAudioType`. A third structure, `VideoSourceCapability`, gives `width`, `height` and `frame`, the last of which is frames per second.

**Statistics.** Four structures carry measurements.

| Structure | Fields |
|---|---|
| `ZoomVideoSDKSessionAudioStatisticInfo` | `frequency`, `latency`, `Jitter`, `packetLossAvg`, `packetLossMax` |
| `ZoomVideoSDKSessionASVStatisticInfo` | `frame_width`, `frame_height`, `fps`, `latency`, `Jitter`, `packetLossAvg`, `packetLossMax` |
| `ZoomVideoSDKVideoStatisticInfo` | `width`, `height`, `fps`, `bps` |
| `ZoomVideoSDKShareStatisticInfo` | `width`, `height`, `fps`, `bps` |

Latency, jitter and packet loss appear only in the two structures whose names contain `Session`, while `bps` appears only in the video and share structures. The packet loss fields are `float` values, and every other statistics field is an `int`.